The bookkeeper at a subtitle-translation studio estimates each job's cost from the text that was delivered, and a few jobs cost more than the estimate. All of them were non-streaming calls in which a backup model did the work.

Server-side fallback on the Claude API (beta header `server-side-fallback-2026-07-01`) explains the gap. If the first model refuses partway through, a non-streaming response omits what it had written, and the fallback model begins without that output. The omitted output is still billed, and it appears in `usage.iterations`. Cost estimates should be built from those entries rather than from the visible text.

In `content`, the studio finds the `fallback` blocks, which mark each handover, at the top and the fallback model's content below them. One exception applies: a request that enables Resumable Messages follows different rules about which blocks stay in `content`.